Files left in `./sutro_memories/` do not survive the next run of the memory demo in Anthropic's Code with Claude building-blocks code-along (cwc-workshops repository). The directory is wiped and recreated each time, which the README's troubleshooting list describes as intentional: "That's on purpose." The folder is where the demo's memory tool files can be inspected after a run. The program that resets it, which covers both the memory tool and context editing, is `06_memory.py`.